Verification, as applied to the Claude API's text editor tool (`str_replace_based_edit_tool`), means confirming that code still behaves as expected after Claude has modified a file. Running tests is one recommended way to do it. For Python files, a simple check is to parse the file with `ast.parse`, which catches syntax errors:

```python
with open(file_path, "rb") as f:
    ast.parse(f.read(), file_path)
```

The check belongs after the edit, when the changed file is in place.